An existing member, already logged in to your product, decides to add Claude as a way to log in. For that person the sign-in should begin from a form and not from a link. A different situation: your back end will want a new ID token some time after the one it receives at sign-in, so it asks for a refresh token. Both cases modify Step 1 of Sign in with Claude, a beta on Claude Platform, as does sending a pushed authorization request.